**Release pipeline setup in the Plugins API: moving off a blocked version**

During release pipeline setup, an upload can cost members a plugin that is not pinned (held on a chosen version) yet. To leave a version that the content scan blocks, use the first case that fits:

1. Another stored version has the content you want: check that version's scan.
2. The plugin is unpinned and its served version is not withheld: finish setup with the served version, then upload the new one as a regular build.
3. Otherwise: upload a new version and check its scan. With the same result and nothing left to change, contact support and stop uploading.